**Inline `SKILL.md` text is sitting in my state file word for word. Alternative?** *I wrote it directly in the `anthropic_skill` resource because it was quick.*

Move the text to a file on disk and point at it. In the Anthropic Terraform provider, each `file` block of `anthropic_skill` sets `path` plus exactly one of `content` (text written in the configuration) or `source` (the path of a file on disk). State keeps `content` in full, as plain text. For `source`, state stores only the file's hash.

```hcl
file {
  path   = "my-skill/SKILL.md"
  source = "skills/my-skill/SKILL.md"
}
```

Remove the `content` argument when you add `source`, because a block can't have both.